**Translation drill: from YAML to environment variables in self-hosted Claude Managed Agents**

Take this fragment of a settings file for a self-hosted Claude Managed Agents server:

```yaml
server:
  max_connections: 200
health:
  check_interval: 30s
```

The two keys are `server.max_connections` and `health.check_interval`, since a dot in a key stands for one level of nesting. To get a variable name, write `CMA_`, capitalize the key, and turn each dot into a pair of underscores. Single underscores already in the key stay as they are:

```
CMA_SERVER__MAX_CONNECTIONS=200
CMA_HEALTH__CHECK_INTERVAL=30s
```

The rule works for most settings. One labeled "File only" has no variable to translate to.

Both values follow strict formats. An integer consists of digits alone, so `+200`, `0200` and `2_000` all break the rule. A duration pairs a number with a unit, as `30s`, `5m` and `1h` do. Lists are the type whose shape changes between the two places: a YAML list in the file turns into a single comma-separated string in a variable. In the file, text that resembles a number or a boolean must be quoted, like `"0123"`, or the server might not start or Helm might change the value without an error.

If both forms were present with different values, the variable would take effect, because variables override the file and the file overrides defaults. The startup log names the origin of each setting you set and of most defaults, and masks secrets as `***`.

Knowing a variable's name doesn't make it advisable to set. On the Docker Compose stack, leave file settings in the file unless the documentation says otherwise. If the file depends on the setting, `docker compose up` can fail with the server left down.